AI rulemaking outside the EU and the US is best tracked, in the view of Anthropic's reg-feed-watcher catalog, through the OECD AI Policy Observatory, which publishes an HTML site at `https://oecd.ai/en/` and a newsletter. Treaties such as the AI Framework Convention can be followed through the Council of Europe's news page, in RSS or HTML. UK bills have a Parliament RSS feed, `https://bills.parliament.uk/rss/publicbills.rss`, that should be verified. All three sit under International in the Regulatory Source Catalog (May 2026) of the regulatory-legal plugin in claude-for-legal.